**Testing `settingSources: ["user"]` with a `SessionStart` hook**

The Agent SDK's `settingSources: ["user"]` setting (`setting_sources=["user"]` in Python) can be checked with a simple test. Create a test directory whose `.claude/settings.json` has a `SessionStart` hook that writes a file, point the `cwd` option at it, and run a session. The file doesn't appear. Remove the `settingSources` option and run the session again, and the file appears.